Claude Max, a paid plan for individual consumers, is offered in two usage tiers named 5x and 20x. Each subscriber picks one of the two. The choice is part of the process for new users signing up at claude.ai, for free users moving to Max, and for Pro users upgrading to Max.